**How the Claude API describes a deleted workspace member**

Three pieces of information describe a deleted workspace member in the Claude API: which User, which Workspace, and what type of object was deleted. The User's ID is the string `user_id`, and the Workspace's ID is the string `workspace_id`. The deleted object type is reported in `type`, whose default is `workspace_member_deleted` and whose value never varies for Workspace Members:

```
type: "workspace_member_deleted"
```

The object made up of these three fields is named `MemberRemoveResponse`, and it belongs to the Workspace Members resource.